Birdwatchers using a migration-tracking app ask how this spring's warbler counts compare with earlier years. The developer wants Claude to read published count pages and calculate the trend, but fears paying twice: once for tokens and again for running the math.

On the Claude API, the code execution tool, which lets Claude run Bash commands and handle files in a sandboxed container, adds no charge when the same request includes `web_search_20260209` or `web_fetch_20260209`, or a later version of either. Those requests pay standard input and output token costs for code execution and nothing extra. The exemption covers code that Claude runs directly and the code execution behind dynamic filtering, which trims web results before they reach the context window.

The condition applies per request. A request that includes neither web tool has its code execution billed by execution time.